Owen manages an office where a Slack channel is reserved for birthday wishes and lunch plans. He set Claude to answer only when tagged, but people still tag it for jokes, and he wants it off there altogether.

He has been using the wrong control. In Claude Tag, **How Claude participates** decides when Claude replies to a channel's messages, and even its **Only when @-mentioned** option has Claude respond once a person mentions it, and lets it reply untagged in threads it already belongs to. Turning Claude off in channels is a separate capability, apart from that setting. An Owner or a Claude Tag admin can do it. If Owen holds one of those roles he can turn Claude off himself; otherwise he should ask someone who does.